"Customers are still getting answers, so can it wait until Monday?" asks the on-call engineer for a dry-cleaning chain's pickup agent. A configuration edit went to the cluster, the new servers won't come up, and the old ones are still serving.

It can't wait. When new self-hosted Claude Managed Agents servers can't start on Kubernetes after a settings change, the old servers hold the old settings only until they restart. The working state lasts no longer than that.

This command shows whether the rollout succeeded:

```bash
kubectl -n cma-server rollout status deployment -l anthropic.com/role=server --timeout=5m
```

On a failure, correct the `server.config` value in the values file immediately. Then rerun `helm upgrade` from the installed release's archive with all current values files and `--set` values, restart the servers with `kubectl -n cma-server rollout restart deployment -l anthropic.com/role=server`, and check the status again.